Sixteen or more servers launched with `&`, 60 or more trials on a fresh database and 60 or more on a warm one: that is the minimum test for a concurrency change to the healthcare plugin's documents server, where a single run is not considered enough. The launches belong under `/bin/bash`, since backgrounding in zsh under the CC sandbox produces false `nice(5)` failures. Desktop-side reproduction evidence turns up by grepping `~/Library/Logs/Claude/main.log` for `LocalMcpServerManager`. These requirements come from the contracts `verify` skill in the anthropics/healthcare repository.